**Comparison: scripted security tooling and Anthropic's CLUE**

CLUE (Claude Looks Up Evidence) is the Claude-powered platform that Anthropic's Detection Platform Engineering team built to triage and investigate security alerts. Anthropic and the team's technical lead, Jackie Bow, contrast it with traditional security tooling on several points.

**Who sets the steps**
- *Scripted approach:* Bow calls it the "SOAR-era instinct," which is to build playbooks, define every step and make the process deterministic. Her team weighed this approach early in CLUE's development, when it debated how tightly to constrain Claude's investigation paths.
- *CLUE:* The team sets boundaries for Claude, namely which tools it can use and which data it can access, and leaves the strategy open. Anthropic calls this the key insight, and it shapes where the team is taking CLUE next.

**How inconsistency is viewed**
- *Scripted approach:* Anthropic says traditional security tooling treats inconsistency as a bug.
- *CLUE:* Non-determinism, where one alert may be investigated differently on different days, is treated as a feature. Sometimes the second path finds something the first missed. At the time of Anthropic's write-up, the team was experimenting with running multiple investigation strategies in parallel and comparing results.

**What the tool is built to capture**
- *Scripted approach:* In Bow's words, "We spent years building systems that encoded how humans investigate."
- *CLUE's direction:* Bow continues, "The next generation of tools should give models the capability to investigate and let them find better approaches than we would have prescribed."